**Checking the tool list when GitLab comments and merge requests fail**

A Claude Code job that leaves no comment and opens no merge request may be missing a tool rather than a token permission. In the beta GitLab CI/CD integration, open `.gitlab-ci.yml`, find the `claude` command in the job's script, and read the value passed to the `--allowedTools` flag. A list that covers this case looks like the following:

```bash
--allowedTools "Bash Read Edit Write mcp__gitlab"
```

The entry that must be enabled there is `mcp__gitlab`.